An engineer at a wedding-photo gallery service wants to watch an image-renaming agent work, so she considers starting the process that runs its commands on her own workstation, next to her SSH keys and unfinished branches.

In self-hosted Claude Managed Agents, where you host both the service and the sandboxes, that process is a worker: a program that takes work from your server and runs the agent's shell and file tools. The agent's `bash` tool is a real shell. It has the worker process's permissions and network access, and the worker does not isolate it. On her workstation, the agent could reach whatever the worker process can reach.

Isolation comes only from what surrounds the worker. When she starts a worker herself, she should run it inside a disposable container or VM that holds nothing she needs to protect.